**Same URL, no `thread` field: do the thread retention rules follow?**

*Half my Claude API calls to `/v1/messages` use threads and half don't.*

The rules follow the parameter. The data handling terms for message threads (beta) have one applicable endpoint: `/v1/messages` when the request includes `thread`, as in this fragment:

```json
"thread": {"type": "create"}
```

For those requests, the server holds the conversation, system prompt and tools in memory, encrypted under a server-managed key, and deletes them no more than 1 hour after the thread's last use. Their status is "Not eligible" for both zero data retention (ZDR) and HIPAA. Your calls that omit `thread` fall outside these particular terms, so check their handling under Claude Platform's general API and data retention terms.